**Q: How do I check that Claude Code picked up our org's policy on a given laptop?**

Open Claude Code in a terminal on that laptop and run:

```
/status
```

Find the list of setting sources and look for `Enterprise managed settings`. Managed settings are the organization-wide policy that reaches a machine as server-managed settings, as an MDM policy, or as a `managed-settings.json` file. If `Enterprise managed settings` is absent from the list, the managed source didn't load on that machine. Run this check early when plugin rules seem to be ignored, because most of the organization-level plugin controls in Claude Code take effect only from managed settings.